**`Property keys should match pattern` in Claude Code**

```text
API Error: 400 ... tools.N.custom.input_schema.properties: Property keys should match pattern '^[a-zA-Z0-9_.-]{1,64}$'
```

Claude Code shows this message when a top-level property name in a tool's input schema doesn't match the quoted pattern, which makes the Claude API reject the request. The maintainer of the MCP server that declares the tool fixes it by renaming the property. A valid top-level name is 1 to 64 characters long and contains only ASCII letters, digits, `_`, `.` and `-`.